`file.content` and `file.sensitivity_labels` appear in every Inference hooks file frame, the request about an upload that Claude Enterprise organizations receive through beta file checks. The first holds the file itself or the reason it was withheld. The second reports what Anthropic found when looking for labels; `mip` denotes a Microsoft Purview Information Protection label. With **Send file content** off, the pair can look like this:

```json
{
  "sensitivity_labels": {
    "type": "found",
    "labels": [
      {
        "type": "mip",
        "label_id": "33333333-3333-3333-3333-333333333333",
        "entra_tenant_id": "44444444-4444-4444-4444-444444444444"
      }
    ]
  },
  "content": {"type": "not_sent", "reason": "not_enabled"}
}
```